**Q: I'm new to Claude Desktop on Claude for Government. What will it stop and ask me about out of the box?**

With default settings, expect an approval prompt in these situations:

- Each time Claude runs a web search.
- In Cowork, the mode for longer tasks with a local workspace folder, when Claude asks to add another folder to the session.
- When Claude takes a connector action.

Connector prompts have one version-dependent exception. In Claude Desktop 20.3155.0 or later, some read-only tools, such as those of the Microsoft 365 connector, don't prompt by default. Other things run without asking, including web page fetches in Chat and Cowork, which are checked against your organization's egress allowlist.